Copying from shell history, a developer at a ferry-timetable service pasted an old `RoleDigest` value into the CloudFormation command for a second Amazon S3 bucket. The test now reports "Anthropic could not assume the verify role".

For Enterprise Frontier Safeguards (EFS, beta) customer-owned storage, when the roles don't have fixed names or the bucket has passed **Test setup** before, inspect the stack whose deploy succeeded. The AWS CloudFormation console shows **Created time** on **Stack info** and `BucketName` on **Outputs**.

Here the stack predates the first deploy for this bucket, so `BucketName` settles it:

* **It names another bucket:** Don't touch the stack. Run the **Connect storage** dialog's command for this bucket.
* **It names this bucket:** The deploy changed a stack that belongs to another bucket. Stop running commands and contact your Anthropic account team immediately.